The feature lifecycle and deprecation policy is a governance rule that the Model Context Protocol (MCP) specification adopted in revision 2026-07-28, under SEP-2596. It defined three states that a feature can be in: Active, Deprecated, and Removed. The policy also set a deprecation window of at least twelve months and established a registry of deprecated features.